**Who handles what in Kubernetes Workload Identity Federation**

Workload Identity Federation (WIF) lets pods in a self-managed Kubernetes cluster reach the Claude API by exchanging a projected service account token, a JWT signed by the cluster, for an Anthropic access token. The duties are spread over four places.

| Place | Duty |
|---|---|
| Pod spec | Projects the token and sets the environment variables |
| Federation rule | Decides which tokens qualify through its `match` block |
| Anthropic SDK | Reads the token file and renews the access token |
| Claude Console | Records why an exchange was denied |

**Pod spec.** `ANTHROPIC_IDENTITY_TOKEN_FILE` names the projected token's mount path. The spec also defines `ANTHROPIC_FEDERATION_RULE_ID`, `ANTHROPIC_ORGANIZATION_ID`, `ANTHROPIC_SERVICE_ACCOUNT_ID`, and `ANTHROPIC_WORKSPACE_ID`, the last of which is required when the rule covers multiple workspaces.

**Federation rule.** The audience is a shared duty. The rule should always require `audience`, and the pod's `serviceAccountToken` projection must use the same string, such as `https://api.anthropic.com`. That pairing is what makes Anthropic turn away tokens carrying the cluster's default audience.

**SDK.** Given those variables, the SDK loads the JWT from disk anew for every exchange and refreshes the Anthropic access token on its own, so the application needs no refresh logic.

**Console.** A rejected exchange can come back as a `401` `authentication_error` with the message `Authentication failed`, which is opaque about the cause. The deny reason appears on the authentication history page at `https://platform.claude.com/keys/workload-identity?tab=history`, the history tab of Workload identity.